A bike-shop repair estimator should type its quotes out word by word. The developer has seen `content_delta` in sample payloads, passes that string when opening the stream from the Python SDK, and gets a 400 that names `event_deltas`.

On Claude Managed Agents (beta), `event_deltas` opts a stream connection in to live previews, which deliver assistant text while the model is still generating. The parameter takes the type of event to preview, not the type of delta. Only `agent.message` and `agent.thinking` are accepted, and a request may carry at most 100 values. A 400 naming the parameter means that one of those two rules was broken. The corrected call is:

```python
stream = client.beta.sessions.events.stream(
    session_id=session.id,
    event_deltas=["agent.message"],
)
```

If every value is already valid, count them, because a list longer than 100 fails in the same way.